A `WorktreeCreate` hook, which replaces Claude Code's default git logic for creating worktrees (isolated working directories), should create its directories outside any git repository. Such a directory may have no git metadata at all, and in that case it passes Claude Code's worktree identity check only when no git repository contains it. If the hook places it inside a repository, git resolves the directory to that repository's checkout, and Claude Code refuses it with the `git resolves its working tree to` message.